While tidying an older rollback script at a publishing house on Claude Enterprise, Mei finds a beta header in every request and wonders whether she can delete the line safely.

The script calls the Update Plugin endpoint of the Plugins API, `POST /v1/organizations/plugins/{plugin_id}`. On that endpoint the header `anthropic-beta: ce-plugins-2026-09-01` is accepted but not required, so the script works if she leaves it in, and she may also remove it. Removing it comes with a condition: a request without the beta header must send `anthropic-version`. If her script never set that header, she needs to add it in the same edit:

```bash
-H 'anthropic-version: 2026-10-21'
```

With that line present, the request needs no `anthropic-beta` header.